**MCP log levels: is it just debug, info, warn, error like most loggers?**

There are eight, and the spelling is `warning`, not `warn`. Model Context Protocol (MCP) logging follows the standard syslog severity levels specified in RFC 5424. From least to most severe, they are `debug`, `info`, `notice`, `warning`, `error`, `critical`, `alert` and `emergency`. The order matters, since a server may send messages at or above the level that a client requests. Exact names matter too: a server SHOULD reject a request whose log level is unrecognized with error `-32602` (Invalid params). Note that MCP Logging is deprecated as of protocol version `2026-07-28`, and new implementations SHOULD NOT adopt it.